**I'm new to the admin side of things. What should I read to understand how Claude Code is governed in an organization, like security, settings, and what happens with data?**

Five guides address governance of Claude Code for organizations. For security, read the Security model guide. For settings, there is the Server-managed settings guide. Data is covered by two separate guides, one titled Zero data retention and the other Data usage. The fifth is the Legal and compliance guide. You will find all five in the reference list on Claude Academy's "Set up and govern Claude Code" page, which covers setup, governance, and rollout of Claude Code across an organization.